**Clearing selected text in Claude Code with a key**

After selecting text inside the Claude Code app, a user may want one keypress that removes the selection, including while in the agents view. This is done by binding a key to a dedicated keybinding action. The action is called `selection:clear`, and it became available on August 17, 2026 with Claude Code 2.1.234.